**Q: New to this. My orchestrator spins up a container for each self-hosted Managed Agents session, but what should that container actually run when it starts?**

You have two entrypoint choices in a Claude Managed Agents self-hosted environment. One is the `ant` CLI command `ant beta:worker run`. The other is a small program calling the SDK worker's `EnvironmentWorker(...).handle_item()` (the Python spelling), which services a single already-claimed work item without polling.

Memory stores settle the choice. If the session attaches any, `handle_item()` is mandatory, because the SDK worker downloads and syncs the stores and the `ant` CLI worker does not mount them. Sessions without memory stores can use either entrypoint.